**Not live yet vs. Delisted for a Claude directory plugin: what's the difference, and who fixes each?**

With either status, people won't find the plugin bundle in the Claude directory, but the next step belongs to different people.

**Not live yet** means the submission is marked published, but nothing is listed yet. Anthropic's directory team has to list it, so Anthropic acts next.

**Delisted** means the plugin isn't visible in the directory. The next step is yours, and only if you want it listed again: select **Relist plugin** in the developer portal at claude.ai/directory/manage. That option is a request to have the plugin back in the directory.